`Raw()`, called on a property's `JSON` entry, yields that property's raw JSON as a string in the Anthropic Go SDK. This form applies to properties that the Claude API response struct defines. With `message` as the result of `client.Messages.New()`, the entry for the ID is `message.JSON.ID`. Properties that the struct doesn't define are reached through `message.JSON.ExtraFields` instead.

```go
rawID := message.JSON.ID.Raw()
fmt.Println(rawID)
```